A property manager finds no urgent messages mentioned in his business report. He cannot be sure whether things were quiet or whether nobody looked.

The Watch List section in the output template of the business-pulse skill, part of Anthropic's Small Business plugin, is written to remove that doubt. When items need attention, each gets a line with the sender or source and a one-line summary:

```markdown
- {{sender / source}} — {{one-line summary of what needs attention}}
```

The double braces mark placeholders that are replaced with real values. When there is nothing to report, the template tells Claude to write "No urgent threads detected." explicitly. The template gives its reason: "so the owner knows the check ran." Reading that sentence, the property manager knows that the check took place and found nothing urgent.